What value identifies our deploy job to Anthropic? A drone-survey company's engineer asks this while filling in the rule for keyless GitHub Actions deploys from the repository `skyplot/agents`.

The job runs `ant apply`, the `ant` CLI command that syncs Claude API resources with files, and authenticates through Workload Identity Federation. It declares `environment: agents-prod`. Because the job names an environment, its identity token's `sub` claim takes the form `repo:<owner>/<repo>:environment:agents-prod`, and the federation rule's `subject_prefix` must match it. For this repository the value is:

```text
repo:skyplot/agents:environment:agents-prod
```

Two more settings finish the setup. The rule should be enabled for a single workspace, the one recorded in the lockfile `claude-lock.json`, so that the token exchange doesn't need a workspace ID. The `agents-prod` environment should also be protected in GitHub, with required reviewers and `main` only.